A private equity team assessing AI leverage in its portfolio companies may want a go / no-go decision per company, quick wins ordered by EBITDA impact across the whole portfolio, and replays that reach several companies at once. EBITDA stands for earnings before interest, taxes, depreciation and amortization. Those three items make up the scan requested by a slash command in the private-equity plugin of anthropics/financial-services, Anthropic's GitHub repository for financial-services workflows. The command, `ai-readiness`, tells Claude to load the `ai-readiness` skill and run the scan, which it spells out as follows:

```text
per-company go / no-go gate, quick wins ranked by EBITDA impact across the portfolio, and replays that hit multiple companies at once
```